**How to price a difficulty router before building it**

A difficulty router puts a predictor in front of two models and sends only the hard requests to the big one. These steps show how to evaluate the idea inside an eval-driven cost search for an app on the Claude API.

**1. Fix the pricing basis.** Write down the price sheet, promo or standard rates, and whether cost is cache-adjusted. Do this first, because the same run can show severalfold different costs under different bases. The gap between flat and cache-adjusted figures opens fastest at high cache rates, as cached input is billed below fresh input.

**2. Do the arithmetic on paper.** Take the rate card and work out what each configuration would cost before spending anything. This step can exclude whole configurations with zero eval runs. A routed design that cannot beat the incumbent even on paper needs no further testing.

**3. Choose the right traffic.** Teams often keep a set of their hardest cases, and it is tempting to reuse it here. That benchmark defeats the router. Every case is hard, so every case goes to the big model, and the routing overhead is paid for nothing.

**4. Price on the full traffic frame.** A router's savings exist only across the whole distribution of requests, so the evaluation must cover that distribution.

**5. Test the predictor.** A favourable estimate from step 2 assumes that the predictor sorts requests correctly. Until the predictor has been tested, label the savings paper-only in any plan or budget.

Paper arithmetic can therefore rule a router out, but it cannot rule one in. Adoption waits for a tested predictor priced on full traffic.